**Can the Anthropic Java SDK authorize against Bedrock with an API key, and if so since when?**

It can. Client support for Bedrock authorization using API keys was added in anthropic-sdk-java 2.7.0, released on 2025-09-10, so you need that version or a newer one. Bedrock support in the Java client is older, dating from 0.6.0 (2025-03-05), but API key authorization came with 2.7.0.

That release also carried two API additions. It added support for the web fetch tool version `web_fetch_20250910`, and it added support for Documents in tool results.